**Q: Are the list prices for Claude what I'll always pay, or can some tokens be billed lower?**

Two reductions apply to the base per-million-token prices. Requests sent through the Batch API are 50% off. Prompt cache reads are billed as a percentage of the base input price, and that percentage is set per model:

- 2.5% on Claude Fable 5.2 and Claude Fable 5.1
- 5% on Claude Opus 5.6, Claude Opus 5.5, Claude Sonnet 5.6 and Claude Sonnet 5.5
- 10% in general, for models outside those two groups

As a worked case, Claude Opus 5.6 has a $4 base input price, so a million cache-read tokens cost $0.20. On Claude Sonnet 5.6, with its $2 base, they cost $0.10.